Input cost falls from $0.20 to $0.048 when 40,000 of a session's 50,000 input tokens are read from cache: $0.04 for the 10,000 uncached tokens and $0.008 for the cached ones. The 15,000 output tokens ($0.30) and the hour of runtime ($0.08) don't change, so the bill moves from $0.58 to $0.428 USD. These figures describe prompt caching in a Claude Managed Agents session on Claude Opus 5.6, whose cache read multiplier is 0.05x. Other models differ; Claude Opus 5 charges $0.50 per million cache hits on a $5 base rate.